**Why can't my team start sessions on an agent I just paused?**

*A colleague paused an agent that risk detection flagged in our self-hosted Claude Managed Agents setup. I assumed that only touched whatever was running at that moment.*

Blocking new sessions is part of what a pause does. Pausing a flagged agent has three effects. All of the agent's running sessions stop. No new session can start. The sandboxes of all of its sessions end, and that covers every session of the agent, not only the running ones.

Your team can start sessions again once the agent is resumed. The third effect is different, because resuming doesn't bring the ended sandboxes back.